**Getting a homemade add-on in front of strangers**

Marta built a set of recipe-costing tools for Claude and keeps them in a GitHub repository. Restaurant owners have started asking for them, and she has been walking each one through a manual setup over video calls.

Anthropic's directory is the public listing she needs. To list a plugin there, a developer submits it from a GitHub repository through the developer portal at claude.ai/directory/manage. Anthropic checks each version before it can go live, so the first release and every later update pass through that check. After the plugin is listed, people add it from claude.ai and use it in chat, Cowork, and Claude Code. Marta's restaurant owners could then find the plugin and add it themselves.